The Cortellis Regulatory MCP, Insira's connector listed as Cortellis Regulatory Intelligence in the Claude marketplace, accepts questions written in natural language. Its listing states that the answers it returns are accurate and referenced, and that they are supported by authoritative regulatory sources. These qualities are the listing's own claims about the connector.